The MCP Infrastructure Working Group supplies tools to related groups in the Model Context Protocol project, and those groups keep their own responsibilities. The SDK Working Group (SDK WG) and SDK maintainers receive shared tools for repository setup, access, CI and publishing, and SDK maintainers stay responsible for their SDKs and releases. Other Working Groups and Interest Groups receive tools for group setup, membership, communication and infrastructure, and each remains responsible for its work and services.